Long ago, Sofia copied a colleague's shell profile that sets `DISABLE_TELEMETRY`. Now she wants Claude to combine many small lookups in her web project into one scripted step, and Claude Code answers `it needs settings that Claude Code downloads from Anthropic`.

The scripted step is Code Mode, an experimental feature in which Claude writes JavaScript that makes several tool calls. The variable she inherited turns off feature-flag fetching, which is where this reason points.

She has two choices. She can update Claude Code to a version that meets Code Mode's telemetry settings requirement. Or she can stay on her version and unset the variable that turns off feature-flag fetching:

```bash
unset DISABLE_TELEMETRY
```

`DISABLE_TELEMETRY` is one example, so a different variable with that effect would need unsetting instead. Either way, she starts a new session afterward.